If a Google Cloud customer plans to ask Anthropic for zero data retention (ZDR, the Legacy ZDR arrangement), the first thing to confirm is who processes the data. Where Google, the cloud provider, is the processor, Google's platform retention and compliance policies describe the equivalent controls; that offering is Claude Models on Google Cloud (Google managed). Where Anthropic is the processor, the customer can request ZDR, and the offering's name is Claude Models on Google Cloud (Anthropic managed).